**Where does Anthropic report progress on its child safety commitments?**

A developer who wants to see how Anthropic is progressing on child safety can look in the Transparency Hub, where the company publishes that reporting. The commitments come from a set of generative AI principles that Anthropic has signed, written by Thorn together with All Tech Is Human. Those principles, and Anthropic's overall approach to protecting children, go by the name Safety by Design.